**The `usage_report` field on `SDKAssistantMessage`**

`usage_report` is a structured copy of Claude Code's `/usage` report, typed `SDKUsageReport`, and requires Agent SDK v0.3.273 or later. When you send `/usage` as a prompt in the TypeScript Agent SDK, the assistant message holds the report as text. The field is attached only if all of these hold:

* The session authenticates with a claude.ai credential.
* The credential shows a known plan type or carries the `user:profile` scope.
* The account isn't on usage-based billing.

Other sessions, such as API-key sessions, and earlier versions get only text, so fall back to it when the field is absent.

```typescript
if (message.type === "assistant") {
  console.log(message.usage_report ?? message.message.content);
}
```